After each Claude response, a catering marketplace runs its own `if` statement to confirm a banquet's guest count is at least 100. The schema already declares `minimum: 100`, so a reviewer asks whether the extra check is redundant.

The answer depends on the SDK helper. For structured outputs, where Claude's JSON follows a schema you provide, most Claude SDK helpers (not the Java SDK) remove unsupported constraints like `minimum` before sending, so Claude sees a plain integer with the limit noted in its description. A helper that validates responses then checks the result in your code against the original schema and all its constraints, including `minimum: 100`.

If the marketplace's helper validates responses, that step already covers the guest count. If the helper does not validate responses, that check doesn't happen, and the hand-written test should stay.